**Can developers on my team open each other's uploads?**

*We just stood up a self-hosted Claude Managed Agents server and turned on the Files API preview. I assumed files were one shared pool, so anybody with the `developer` role could reuse a PDF that a teammate uploaded. Is that how it works?*

Files aren't a shared pool for that role. A person with the `developer` role, and likewise a person with the `user` role, reaches two sets of files: the ones they uploaded themselves, and the files of sessions that they are able to read. A teammate's PDF that falls in neither set is out of reach. Access to every file on the server belongs to administrators and the server API key.